**We're about to ship the refusal note for Claude Opus 5.6, the one saying a safety classifier stopped the response and to assume the stop was right. Any downsides? Does it end the refusals?**

It has one measured downside, and it doesn't end the refusals. In Anthropic's testing, the note, sent in a `user` message, lowered how often Claude Opus 5.6 argued with a refusal. The trade-off was that the model became more likely to leave other parts of the stopped request unfinished, so check for dropped work.

Repeat refusals remain possible with the note in place. As long as the refused request stays in the conversation, you can get `stop_reason: "refusal"` again until you reset the conversation's context.